**We have workspaces in two AWS regions. One call to the analytics cost endpoint gives the company-wide total, right?**

Not on Claude Platform on AWS. There, a request to the beta Usage and Cost Analytics API covers only the workspaces in the AWS region of the endpoint you call. With two regions, call each region's endpoint and combine the results to cover the whole organization. The same holds for the usage endpoint.

Check your breakdowns too, because several dimensions are `null` on every row on this platform: `user_profile_id`, `claude_tag_category` and `claude_tag_user_id`, plus the Claude Managed Agents dimensions `agent_id`, `environment_id`, `deployment_id` and `session_id`. Grouping by any of them won't separate your usage or cost there.